**Zero timeouts in 15,172 runs**

No run over 60 seconds, at most 8 model calls against a cap of 16, and a single call hitting 16,000 output tokens: those were the counts across 15,172 agent task runs on the Claude API. Opus 5.5 and Sonnet 5.5 peaked at 5 calls in a task, while Haiku 5.5 peaked at 8 and produced the one call at the token ceiling. A timeout, a turn cap and `max_tokens` thus bounded the wait nearly for free. The figures came from the Latency Optimization sweep that the Claude Cookbook published on November 2, 2026.